Each time a property manager asks for a maintenance plan, the landlord assistant that Priya built on the Claude API with `claude-sonnet-5-6` calls three tools in sequence: open tickets, contractor availability and quotes. Priya set `max_tokens` once and assumed it capped the whole job. Her logs show the job producing more than that number in total.

Nothing is broken. With thinking and tool use, `max_tokens` is a per-request limit. A tool loop counts as one assistant turn however many requests it takes: each user message that carries tool results continues the turn, which ends only at Claude's full response. Priya's job is one turn made of several requests, and `max_tokens` applies to each of them separately, so it never bounds their sum.

She should read `max_tokens` as the ceiling for one request. For the turn as a whole, a task budget gives Claude a target.